To shut down a Helm install of a replaced beta MCP tunnel in Claude Enterprise, get the pods gone first and uninstall second. Repeat this for each install of the old tunnel, substituting its own name if it isn't `mcp-tunnel`:

```bash
kubectl -n mcp-tunnel scale deployment/mcp-tunnel --replicas=0
kubectl -n mcp-tunnel wait --for=delete pod --timeout=330s \
  -l app.kubernetes.io/instance=mcp-tunnel,app.kubernetes.io/component=gateway &&
  helm uninstall mcp-tunnel -n mcp-tunnel
```

The `&&` lets `helm uninstall` run only when the wait succeeds. A wait that times out may mean a stuck pod, which `kubectl -n mcp-tunnel get pods` shows. Check it before trying again.